**Changing tools after Claude pauses its turn**

*Claude's turn paused right after a server tool result, and I tried to take a tool away at that moment with a system message. A text instruction in the same spot works. Why doesn't the tool change?*

The Claude Messages API treats those block types differently after a paused `assistant` turn, meaning one that ends in a server tool result. In that position a `role: "system"` message may contain `text` blocks, while `tool_addition` and `tool_removal` blocks are not accepted. Those two blocks belong to mid-conversation tool changes, a beta feature for altering which tools the model can use between turns while keeping the cached prefix intact. Resume the paused turn first, and then put the tool change in the next `system` message.